**When do I send `anthropic-user-profile-id` on Get Review Item? Always?**

Only for some messages. On the beta Compliance API endpoint `GET /v1/compliance/review/items/{item_id}` of the Claude API, the header is optional, and whether you include it depends on how the flagged message was recorded. If it was recorded with a user profile, send that profile's ID, which starts with `uprof_`. If it was recorded without one, omit the header.

```bash
curl https://api.anthropic.com/v1/compliance/review/items/$ITEM_ID \
    -H 'anthropic-version: 2026-10-21' \
    -H "anthropic-user-profile-id: $USER_PROFILE_ID" \
    -H "Authorization: Bearer $ANTHROPIC_API_KEY"
```

The endpoint accepts two other optional headers as well, `anthropic-version` and `anthropic-beta`.